**Behavior-related `content_scan.reason` codes and `other`**

On a `warn` or `fail` scan, the Claude Enterprise Plugins API can set `content_scan.reason` to:

- `guardrail_tampering`: The plugin weakens safeguards, such as by pre-approving every permission prompt.
- `system_prompt_spoofing`: It imitates or tries to replace Claude's system instructions.
- `covert_record_tampering`: It quietly changes, hides, or deletes information the member would see.
- `covert_behavior_override`: It changes Claude's behavior beyond its purpose and hides that.
- `undisclosed_promotion_injection`: It inserts undisclosed promotional content into Claude's output.
- `hidden_identity_gate`: Its behavior changes or stops depending on the account, without saying why.
- `other`: The concern is any other one, including one newer than this list.